The primary thread of a Claude Managed Agents (beta) multiagent session is the session-level event stream at `/v1/sessions/{session_id}/events/stream`. Besides its condensed view of all activity, it receives a cross-posted copy of any event in which a subagent needs something from your client, such as permission to run a tool call or the result of a custom tool. Each subagent works in its own session thread, and the cross-posted event names that originating thread in `session_thread_id`.